Summarizing the early part of a Claude conversation while resending the latest turns unchanged depends on one opt-in value, and its location varies by platform. On Amazon Bedrock (bedrock-runtime), calls go through the InvokeModel API and the value belongs inside the request body. With Anthropic's Python SDK it is listed in the `betas` argument of `client.beta.messages.create`. The feature is keep-tail compaction, in beta on select models of the Messages API, and the required beta value is `compact-2026-09-04`.